**"How long do you store my organization's data?" (Anthropic Privacy Center)**

"How long do you store my organization's data?" is an article in Anthropic's Privacy Center. It gives more information on how Anthropic collects, uses, and stores feedback data from Claude Team and Enterprise organizations. That makes it relevant to the thumbs up / thumbs down feedback that members submit to Anthropic, which a Primary Owner or Owner can manage with the "Rate chats" setting.